**Setting up a `permissions.additionalDirectories` entry to load skills**

A `permissions.additionalDirectories` entry loads skills, commands and subagents on Claude Code v2.1.349 or later after three steps:

1. List the directory under that key in the project's `.claude/settings.local.json`. Skip this if it was saved in this project with **Yes, and remember this directory** in `/add-dir`.
2. Start Claude Code in the listed directory, and accept the trust dialog if it appears.
3. Start Claude Code in the project. If the trust dialog appears, accept it and restart.

The directory must be outside the other working directories. Use `--add-dir` instead for projects outside Git or where Git has ever tracked that file.